**Monitor tool and plugin monitors: wider availability**

The Monitor tool and plugin monitors were added to more Claude Code setups in version 2.1.310 (October 23, 2026). They became available on Bedrock, Vertex and Foundry, and also when telemetry or nonessential traffic is disabled. A restriction came with the addition: long foreground sleeps became blocked in those setups too.